**Q: The plugin object and the version object both have `description` and `content_scan`. Are those duplicates? Building an internal dashboard for Claude Enterprise plugins.**

They share names but can describe different builds. In the Claude Enterprise Plugins API, the plugin's `display_name`, `description`, `manifest_version`, `content_scan`, `components` and `reach` are served-version fields, meaning they reflect the version members receive. A version object has those same six fields, filled in for that one version.

Two more are worth a dashboard column. `release_notes` holds the text sent with the upload, which claude.ai shows in its version history. `created_by` records who uploaded the version. An upload made with an API key looks like this:

```json
{
  "release_notes": "Adds the call-prep command.",
  "created_by": { "type": "api_actor", "api_key_id": "apikey_01Nq9vN6rT2zH7uW4bX5mR8s" }
}
```